**Which Google identity gets the role grant?**

On Compute Engine, Cloud Run, or GKE, a self-hosted Claude Managed Agents server with `inference.provider: vertex` can act as the attached service account. The other possibility is the file named by `GOOGLE_APPLICATION_CREDENTIALS`. Both are forms of Google Application Default Credentials. Besides enabling the `aiplatform.googleapis.com` API and your Claude models in the project, you grant whichever identity is in use one role on that project, `roles/aiplatform.user`.